Differentiating a math lesson with the Learning Commons Knowledge Graph draws on six kinds of lookup, each with its own tool. The standard is resolved by `find_standard_statement`. Prerequisite and forward standards come from `find_standards_progression_from_standard`, misconceptions from `find_misconceptions_for_standard`, and sub-skills from `find_learning_components_from_standard`. Curriculum lessons are located with `find_curriculum_lessons`, and their materials are retrieved with `find_materials_for_lesson`. Together these make up the Mathematics tool list of the `k12-lesson-differentiation` skill for Claude for Teachers.